A purchasing assistant for a restaurant group pauses to get approval for an order, and the manager types a new request without answering. The app can't get that request accepted. In Claude Managed Agents, a session waiting on the client (`stop_reason: requires_action`) or paused at its budget (`budget_reached`) accepts only settle events. These resolve work already in progress and start no new work. There are four:

```
user.tool_confirmation
user.tool_result
user.custom_tool_result
user.interrupt
```

A `user.message` is outside this list. The app should put the pending approval in front of the manager and send a `user.tool_confirmation`, holding the new request for later. One exception applies: with async tools, a session waiting on the client usually accepts a `user.message` too.